During a budget freeze, a nonprofit's administrator switches off extra usage for her Claude organization. She writes the organization-wide cap on a sticky note, worried that she will have to enter it again later, and wonders why her report still shows the old figure.

The `is_enabled` field explains both. The Claude API's List Spend Limits endpoint (`GET /v1/organizations/spend_limits`) returns this read-only boolean on each spend limit. On the `organization` limit it is `false` when extra usage is switched off for the organization. The `amount` is kept during that time and applies again when extra usage is switched back on, so the sticky note is unnecessary.

For all other limits `is_enabled` is always `true`, so her report should check it on the `organization` limit. The endpoint is in beta and requires `spend-limit-reads-2026-09-26` in the `anthropic-beta` header.